**Eleven methods to connect a store to the commerce-agents shopping agent**

Connecting a store to the reference shopping agent in anthropics/commerce-agents means writing 11 abstract methods. The cart accounts for four of them, the catalog and orders for two each, and preferences, policies and fulfillment for one each. Default implementations already exist for `checkout_handoff`, `get_disclosure` and `get_account_context`, which are outside the count of 11. The class that defines this interface is `StorefrontBackend`, found in `shopping_agent/backend.py`.